**How to pre-approve tools for a scripted Claude Code run**

Suppose a script asks Claude Code to refresh a docs folder, consult one website, search the web and run a deployment skill. The `--allowedTools` CLI flag is the way to approve those tools ahead of time.

1. **List the actions and write one rule for each.** Rules follow the `ToolName(specifier)` format, where the specifier limits the rule to certain uses of the tool:

```text
Edit(/docs/**)
WebFetch(domain:example.com)
Skill(deploy *)
Agent(Explore)
WebSearch
```

2. **Skip the extra read rule.** Allowing `Edit(/docs/**)` lets Claude read that path too, so `Read(/docs/**)` would add nothing.

3. **Use the right kind of specifier.** WebFetch rules are keyed to a domain. Skill rules are compared against the skill's name. Agent rules are compared against the type of subagent, a helper that works in its own context window.

4. **Leave parentheses off where no specifier belongs.** `WebSearch` has none, so the choice is all web searches or no web searches. To cover every call to another tool, such as `ExitPlanMode` or `ShareOnboardingGuide`, give the plain name in the same way.

5. **Pass the rules to `--allowedTools`.** Rules for tools the run must not use go to `--disallowedTools`.

The rules stay valid if the workflow moves elsewhere. The same strings work under `permissions.allow` or `permissions.deny` in settings, in the `/permissions` interface, in a skill's `allowed-tools` frontmatter, and in the `allowedTools` and `disallowedTools` options of the Agent SDK.